**How to bring up camera mode in a Zoom App**

These steps follow the quick start in the Zoom plugin's guide to camera mode, the part of the Zoom Apps SDK Layers API that overlays graphics on a user's own camera video.

1. Import `zoomSdk` from `@zoom/appssdk` and call `zoomSdk.config()` with the capabilities below and `version: '0.16'`.

```javascript
import zoomSdk from '@zoom/appssdk';

const config = await zoomSdk.config({
  capabilities: [
    'getRunningContext',
    'runRenderingContext', 'closeRenderingContext',
    'drawParticipant', 'clearParticipant',
    'drawImage', 'clearImage',
    'drawWebView', 'clearWebView',
    'postMessage', 'onMessage',
    'onRenderedAppOpened'
  ],
  version: '0.16'
});
```

2. Read the frame size from the returned configuration. The `renderTarget` value is the size of the virtual camera frame, and its default is 1280x720.

```javascript
const rtWidth = config.media?.renderTarget?.width || 1280;
const rtHeight = config.media?.renderTarget?.height || 720;
```

3. Enter camera mode with `await zoomSdk.runRenderingContext({ view: 'camera' })`.

4. Hold off drawing until the browser engine is ready. Camera mode runs on CEF (Chromium Embedded Framework), which needs time to initialize, and a draw call made too early fails silently. The guide marks this race condition as critical. The quick start therefore places its drawing code inside a handler registered with `zoomSdk.addEventListener('onRenderedAppOpened', ...)`.

5. Inside that handler, build the picture in layers ordered by `zIndex`. The user's own video goes in first as the background through `zoomSdk.drawParticipant` at `zIndex: 1`, covering the full frame from `x: 0, y: 0`. A branded frame follows through `zoomSdk.drawImage` at `zIndex: 2`. A webview overlay from `zoomSdk.drawWebView` is optional and uses `zIndex: 3`.

6. Leave camera mode with `await zoomSdk.closeRenderingContext()`.